To verify the signature on a Claude Tag identity token from Federated agent access, a gateway or server fetches the signing keys, which it can do without any credentials. The keys are served as a JSON Web Key Set at `https://identity.anthropic.com/agents/jwks.json`. A verifier can also find that location through the `jwks_uri` field of an equally open file at `https://identity.anthropic.com/agents/.well-known/openid-configuration`, which is the issuer's OpenID Connect discovery document.